**Q: Paging through the Claude Enterprise `cost_report` and got a 410 halfway. How is pagination supposed to work?**

When a response from the legacy endpoint `GET /v1/organizations/analytics/cost_report` contains `"has_more": true`, take the opaque cursor in `next_page` and send it as the `page` parameter. Keep every other parameter unchanged. Once `has_more` is false, `next_page` is null and you are done.

HTTP 410 means your cursor expired, which can happen after the underlying data refreshes. Data is typically refreshed every 4 hours. You can't resume from an expired cursor, so restart from the first page. The report is available on a Claude Enterprise plan with an API key that has the `read:analytics` scope, and new integrations should use `GET /v1/organizations/analytics/cost` in the Usage and Cost Analytics API.